# How to run a nightly back-office task behind a login screen

This procedure is for an agent that uses Claude Opus 5.5 and the Claude API's computer use toolset (`computer_toolset_20260801`) to maintain a slow internal web application over many sessions.

**1. Weigh the login risk first.** Using computer use inside applications that require sign-in raises the chance of bad outcomes from prompt injection. Read Anthropic's guidance on mitigating jailbreaks and prompt injections before you hand over an account.

**2. Supply the account in XML tags.** The username and password go in the prompt:

```text
<robot_credentials>
username: nightly-bot
password: (the account password)
</robot_credentials>
```

**3. Implement pauses.** The `wait` member delays the next action by `duration` seconds, with a ceiling of 300, which suits the time the application spends loading after sign-in.

**4. Require evidence after each step.** Claude sometimes proceeds as though an action worked without checking the result, and a failed login would spoil everything after it. Add this to the prompt:

```text
After each step, take a screenshot and carefully evaluate if you have achieved the right outcome. State in one sentence what the screenshot shows and whether the step succeeded. If it didn't, try again. Only when you confirm a step was executed correctly should you move on to the next one.
```

**5. Open every session with an end-to-end check.** Verifying only after a change is implemented isn't enough for an agent that spans sessions. Have it exercise the application in the browser before new work starts, because such checks catch regressions from earlier sessions that code-level review alone misses.